**Q: I recall the `ChatManager` example in the Zoom plugin's Video SDK for Web chat guide validating things before it sends. Is that so, and what does it check?**

It does, for both text and files. `sendMessage(text, receiverId = null)` reads the chat privilege and throws "Chat is disabled" when it is `ChatPrivilege.NoOne`. Otherwise it calls `send` if a receiver ID was given and `sendToAll` if not. `sendFile` throws if file transfer is off or the file is larger than `maxFileSize`, in bytes:

```javascript
if (!this.chatClient.isFileTransferEnabled()) {
  throw new Error('File transfer is disabled');
}

const settings = this.chatClient.getFileTransferSetting();
if (file.size > settings.maxFileSize) {
  throw new Error(`File too large. Max: ${settings.maxFileSize} bytes`);
}
```